**I'm new to business texting and keep seeing terms like 10DLC and short code. Can the Sent connector help me work out what's required before I send SMS?**

It can. Those terms are number types, and the Sent connector for Claude checks SMS sender requirements by country and by number type. The types it covers are 10DLC, toll-free, short code, local, mobile and alphanumeric sender ID. After the check, Claude can also get a setup plan that lists the required fields. The two compliance tools are `compliance.requirements` and `compliance.setup_plan`. Sent's listing offers "What do I need to set up a 10DLC sender in the US?" as a sample question to ask Claude.